**Questions and answers: merchant analysis and data in the ACME retail example**

*Which files feed the portal in the anthropics/commerce-agents retail demo?*
In Anthropic's anthropics/commerce-agents repository, the retail example keeps its fixtures in `data/`. The merchant portal reads `merchant_metrics.json`, `merchant_inventory.json`, `merchant_campaigns.json` and `merchant_messages.json`. The storefront is fed by `catalog.json`, `users.json`, `orders.json`, `policies.json` and `memory-seed.json`.

*How are products with options stored?*
Four products have them. The catalog writes their variants compactly and `demo_common` derives the remainder; `docs/backends.md` explains how.

*Is analysis enabled?*
Yes. `api/agent_config.py` holds both agent configs, and analysis is on. `MERCHANT_ANALYSIS_CODE_EXECUTION=1` adds the hosted sandbox, and `MERCHANT_ANALYSIS_MODEL` replaces the model that the analysis delegate uses. The delegate's queries go through `execute_analysis_query` in `api/mock_merchant.py`, which serves a read-only SQLite view of the merchant backend's state.

*What should happen when the data cannot fully answer a sales question?*
The README tests this with "Which category drove last week's change in sales, and by how much?" It describes a good answer as one that reads the snapshot and the daily series, reports that kids-room (the only category broken out) gained more than the whole store so the rest slipped, and says that the data has no full category split.

*And when a listing field has no value in the record?*
Asked to fill in wall coverage and material for the ocean wall decals, a good answer, according to the README, reads the listing, finds neither value, and asks the merchant to supply them instead of putting a material or coverage figure on the page.